**Where can Claude artifacts load JS libraries from? Any CDN?**

Not any CDN. Artifacts in Claude Desktop and claude.ai can load JavaScript libraries, such as React or a charting package, from six external hosts:

- `cdnjs.cloudflare.com`
- `cdn.jsdelivr.net`
- `cdn.tailwindcss.com`
- `code.jquery.com`
- `unpkg.com`
- `cdn.plot.ly`

No other external host can supply a library to an artifact, so these six are the complete set to consider for library access when you write an allowlist. If your network blocks them, any part of an artifact that relies on a library doesn't work, and there is no fallback. Administrators who block them should use a fast rejection so that the request fails at once.